**Q: Sometimes `/claude-api latency-optimize` edits my files, and sometimes it only shows a diff. What decides that?**

Your wording does. In this claude-api skill workflow, asking for changes already counts as a yes to edit:

| You say | What happens |
|---|---|
| "Make it faster", an idea to try, "find what you can" | Uncommitted working-tree edits, no further prompt |
| Bare subcommand, a question, a request for links, "change nothing" | The diff is described and offered |

Permission to edit stretches no further than that. Billed Claude API runs need their own yes, and so does committing. The edits also assume you're present: when you're away, the application's files stay as they were and changes come back as patch files.